**Teaching the agent to create action buttons**

Before the agent in the Claude Agent SDK email-agent demo can offer one-click actions, it needs to know which templates (reusable, user-specific action definitions) it can use, what format to emit, and what makes a good action. The demo's Actions Specification (v2) supplies all three through text added to the system prompt. The template list is loaded dynamically into a placeholder. The added block goes under the heading "Action Capabilities" and begins like this:

```markdown
## Action Capabilities

You can create interactive action buttons that users can click to execute specific operations.

### Available Action Templates:

{INSERT LIST OF TEMPLATES HERE - dynamically loaded}
```